Proxy logs at Olu's company show an odd pattern: one or two requests lasting roughly 20 minutes, followed by `502` or `504` errors. Developers say these line up with Claude Code turns in which Claude thinks for a long time. On their Claude apps gateway, `provider: anthropic`, the Anthropic API, is the model's only upstream. Olu is tempted to adjust `timeouts.upstream_ttfb_ms` in the gateway configuration.

That key should stay as it is for this fix. The setting to raise is `CLAUDE_STREAM_IDLE_TIMEOUT_MS`, Claude Code's stream idle timeout, delivered in a gateway policy. Olu adds it as an `env` entry to the `gateway.yaml` policies that already deliver Claude Code settings to the affected developers, restarts the gateway, and has those developers restart Claude Code.